A dev server launched by a sandboxed Bash command on macOS needs to listen on a port, and other sandboxed processes may need to connect to localhost. The Python Agent SDK covers both abilities with one boolean in the `network` portion of the sandbox settings. It is off unless you change it, as the default is `False`. The key is `allowLocalBinding`, defined in `SandboxNetworkConfig`.

```python
sandbox_settings = {
    "enabled": True,
    "autoAllowBashIfSandboxed": True,
    "failIfUnavailable": True,
    "network": {"allowLocalBinding": True},
}
```